Switching to a Compliance Access Key that covers only the project's organization is the remedy for one particular Claude Compliance API refusal. It occurs when deleting a project in the new projects experience, or a file in it, and the owning organization's compliance settings allow only a key created in that organization to delete that kind of project. Nothing is deleted by the refused call. The response is a 403 `permission_error` whose `error.details.error_code` is `organization_requires_own_api_key`.